Darnell runs an MCP server behind a load balancer that routes by region. One partner's client puts `"region": "us-west1"` in the request body but sends nothing about it in the HTTP headers, and Darnell is tempted to let those calls through.

He shouldn't. In the Model Context Protocol's Streamable HTTP transport, a tool parameter marked with `x-mcp-header` is mirrored into a custom header, here `Mcp-Param-Region`. SEP-2243 (created 2026-02-04, Final) says that when this header is omitted while the body contains the value, the server MUST reject the request with HTTP 400 and the `HeaderMismatch` error code. That code appears as `-32001` in the SEP and is `-32020` in the current MCP specification. His load balancer, as an intermediary, MAY reject with a 400 status code too. The partner fixes it by adding `Mcp-Param-Region: us-west1`.